# Handover letter to the next maintainer of our `ant` scripts

You are inheriting a set of shell scripts that call the Claude API through `ant`, its command-line client. These notes say where I looked things up while maintaining them.

When I forgot what a resource was called, I stayed in the terminal. One command prints the list of resources locally:

```bash
ant --help
```

Commands have the shape `ant <resource>[:<subresource>] <action> [flags]`. Once I had the resource and the action, I put `--help` at the end of that subcommand to see the flags and parameters it accepts:

```bash
ant messages create --help
ant beta:sessions:events list --help
```

For questions about a particular endpoint, I opened the Claude API reference. It documents every API resource that the CLI exposes, and it is where endpoint-specific parameters, request fields and response schemas are written down. I checked the response schema there before writing a `--transform` expression, which is the GJSON path that filters or reshapes a response.

Two further guides answer questions that go beyond how a single command takes input and prints output:

- **CLI scripting and automation** deals with keeping API resources under version control, with scripting patterns, and with using the CLI from Claude Code. Read it before you restructure how the scripts chain commands.
- **CLI authentication options** deals with API keys, headless hosts, multiple workspaces and named profiles. Read it before you move the scripts to a server or point them at a second workspace.

Agents, sessions, deployments and environments are beta resources, so their commands carry the `beta:` prefix, and you need to include that prefix when you ask for their help text.